**Running Claude Code in CI when developers use a Claude apps gateway**

CI jobs should call the model provider directly, because signing in to a Claude apps gateway means a developer approving a device flow in a browser. If a Claude Code job using `apiKeyHelper`, `ANTHROPIC_AUTH_TOKEN` or `ANTHROPIC_API_KEY` exits as soon as it starts, check whether the runner received the managed settings meant for developer machines. The keys that cause this exit, and that must stay off runners, are `forceLoginMethod` and `forceLoginGatewayUrl`:

```json
{
  "forceLoginMethod": "gateway",
  "forceLoginGatewayUrl": "https://claude-gateway.internal.example.com"
}
```